Not every second of a Claude API task is spent inside the model. An agent may wait on a slow tool, retry after hitting a rate limit, or pause for a compaction; requests may be held in queues or delayed on the network; and the application does processing of its own. The approximate task-time equation accounts for model time with calls × time to first token plus output tokens ÷ output speed, and groups these outside delays under the label "everything else".